**Q: Once I've deployed Reg Monitor it'll just fire every week on its own, since weekly is the default, right?**

No. Weekly is the default cadence for Reg Monitor, the regulatory-feed Managed Agent template in Anthropic's claude-for-legal repository, but the cookbook does not schedule itself. The cadence lives in the deploying team's own workflow engine, so the team has to set up the recurring runs there. Weekly may also be the wrong interval for some teams. The README notes that active regulatory environments may warrant daily runs, and it gives financial services rulemaking cycles and cross-border AI regulation as examples.